`using-searchatlas` is a skill included in the SearchAtlas Toolkit plugin on the Claude marketplace. It holds foundational routing rules, golden rules and a parameter reference for the toolkit. The skill's description says to use it whenever the user works on tasks such as SEO, Google Business Profile (GBP), PPC / Google Ads, or content generation.